Before adopting a new tool for quarter-end, a finance director at a construction firm wants to know what she will actually receive after running this command:

```
/financial-statements quarterly 2024-Q4
```

The financial-statements skill in Anthropic's finance plugin (anthropics/knowledge-work-plugins) specifies five deliverables. They are a formatted income statement with comparisons, a key metrics summary, a material variance listing with investigation flags, suggested follow-up questions for unexplained variances, and an offer to drill into any specific variance with `/flux`.

The material variance listing is a table of all the differences that require investigation. Its columns are Line Item, Variance ($), Variance (%), Direction, Preliminary Driver and Action. In the template's sample row the direction reads "Unfav." and the action "Investigate", while the preliminary driver is marked "[If known]". The skill says qualified financial professionals should review all statements before use in reporting or filings.